**`timeout_minutes` (Claude Code Action v0.x input)**

`timeout_minutes` was an input of Claude Code Action v0.x, placed under the step's `with:` block:

```yaml
- uses: anthropics/claude-code-action@beta
  with:
    timeout_minutes: 30
    anthropic_api_key: ${{ secrets.ANTHROPIC_API_KEY }}
```

In v1.0 it is deprecated in favor of `timeout-minutes`, a setting that belongs to GitHub Actions itself and is spelled with a hyphen rather than an underscore. The location changes as well: `timeout-minutes: 30` is configured at the job level, next to `runs-on: ubuntu-latest`, and not among the action's `with:` inputs.